**Launch timeline: one submission for the app and its connectors**

This timeline covers an OAuth app for Signing in with Claude (beta) whose connectors should offer sign-up through Claude's **Continue with Claude** dialog box as early as possible.

**Before submitting.** Test every connector on its claude.ai test page. Confirm that you can show your Claude sign-in button to everyone when approval comes. If you can't, leave the connectors out, because Anthropic can turn on the dialog box as soon as it approves the app.

If **Who can link** is limited to your Claude Console organization, outsiders get an approval page saying "Can't sign in to" your app until you open it to other people. Opening it before approval leaves only test users able to sign in, and other members lose access. Adding up to 10 of them as test users in the same save keeps them in. Opening an app that Anthropic has approved lets anyone sign in after a few minutes.

**At submission.** The publish dialog box in the Console might display **Include your connectors**. Pick at most 10, each with a server that uses this app's client ID. The Console submits them right after the app.

**During review.** If you published without connectors, look for **Submit for review** under **Connectors** on the **Settings** tab. It might be available, and from your default workspace it attaches connectors to the review in progress.

**When the status turns Active.** Show the sign-in button to everyone. Then check each connector individually, since an approved app doesn't imply approved connectors.

**After the dialog box is enabled.** A missing dialog box may only reflect timing. Verify that Anthropic turned it on, and if fewer than 2 hours have passed, try again later.